**"Alice" and "Alice's Slack": separate labels for container and contents**

A vault of MCP server credentials in Claude Managed Agents (beta) might be called "Alice" while a credential in it is called "Alice's Slack". Each object carries its own label. Java developers set both with a method called `displayName`: once on `VaultCreateParams.builder()`, and again on `CredentialCreateParams.builder()`, next to `auth`.

```java
client.beta().vaults().credentials().create(vault.id(),
    CredentialCreateParams.builder()
        .displayName("Alice's Slack")
        .auth(auth) // BetaManagedAgentsMcpOAuthCreateParams
        .build());
```